Five outreach jobs map to five skills in one Claude marketplace plugin. Checking how a campaign is doing uses `campaign-health-check`, working today's list uses `daily-outreach-todo`, writing with a saved voice prompt uses `draft-in-my-voice`, choosing contacts and drafting first emails uses `plan-outreach-sequence`, and sending an approved contact to the CRM uses `push-approved-to-crm`. All five ship in the XO Medtech plugin.